**Migration note: replacing a key that holds `read:compliance_org_settings`**

Before June 30, 2026, the Claude Compliance API's effective organization settings endpoint required its own scope, `read:compliance_org_settings`. That scope has been retired. Nobody can select or grant it when creating a key, and a Compliance Access Key that carries nothing else receives 403 Forbidden. The endpoint, which returns the settings enforced for one linked organization, now requires `read:compliance_org_data`.

1. Create a new Compliance Access Key with `read:compliance_org_data`.
2. Put it in `ANTHROPIC_COMPLIANCE_ACCESS_KEY` and test it. Replace `{org_uuid}` with the UUID of one of the parent's linked organizations; the parent organization itself is not a valid target.

```bash
curl --fail-with-body -sS \
  "https://api.anthropic.com/v1/compliance/organizations/{org_uuid}/settings" \
  -H "x-api-key: $ANTHROPIC_COMPLIANCE_ACCESS_KEY" \
  -H "anthropic-version: 2026-10-21"
```

3. Look through the `api_keys` array of the response for leftovers. Keys whose only scope is the retired one stay listed for audit and cleanup visibility, although the scope grants no access anymore.
4. Identify each leftover. An entry has `type` (`compliance_api_key`), `id`, `name`, `scopes`, `is_active`, `created_at`, `expires_at`, and `created_by_id`. Use `scopes` to spot the retired scope and `created_by_id` to see which user created the key. That last field can be `null`.

Two details affect the cleanup. The secret value of a key is never returned, so you cannot match an entry to a deployed credential by comparing secrets. Also, a deactivated key does not vanish from the array: it is included with `is_active: false` so that you can review which keys previously had access.

If the test in step 2 still gives 403, confirm that the key being sent really has `read:compliance_org_data`.